After every tournament weekend, a chess site asks Claude for commentary on a large pile of finished games, with many calls in flight together from asynchronous Python. The developer wants better performance under that load without leaving the official library.

The Anthropic Python SDK sends its requests over `httpx2` by default. For improved async performance and concurrency, it can run on the `aiohttp` HTTP backend instead. That backend comes from an optional extra, so the install command changes:

```bash
pip install "anthropic[aiohttp]"
```

Once the extra is in place, the code imports `DefaultAioHttpClient` alongside `AsyncAnthropic` from `anthropic` and passes `http_client=DefaultAioHttpClient()` when it constructs the client. The awaited `client.messages.create(...)` calls, with a model such as `claude-opus-5-6`, keep the same arguments.